**Q: Signing a client contract that runs through autumn 2027, and we'd build on Claude Opus 5.6. Could it be retired mid-project?**

A: Not within that window. Claude Opus 5.6 (`claude-opus-5-6`) was released on December 21, 2026 as the latest model, with the status Active. Its retirement is set at not sooner than December 21, 2027, one year after release. A project that ends in autumn 2027 finishes before that date. Read the date as the earliest possible retirement and not as a scheduled shutdown. If the contract might be extended past December 21, 2027, the commitment doesn't cover that extra period.